**Empty reply after my "running" result, then the job finished. What goes in the message?**

Claude Messages API, async tools. I answered a slow call with `status: "running"` for job 12, Claude's response was empty, and I left it out. Job 12 is done now. Do I append a second block?

**Answer:** No, one message can hold only one result per call. Swap that first running result for the final result by itself, and carry the job ID over so the work stays identifiable. Your last message ends up like this:

```json
{
  "role": "user",
  "content": [
    { "type": "tool_result", "tool_use_id": "toolu_01", "content": "Job 12: 227 passed, 1 failed: test_login" }
  ]
}
```

Avoid merging in the old "still running" wording, since it can lead Claude to call the `wait` tool and never report the outcome.